**Glossary: advisor terms in Claude Managed Agents (beta)**

**Primary thread.** The main thread of a session, where the agent or coordinator runs. No other thread may consult the advisor.

**Advisor.** An additional model that the primary thread turns to partway through a turn when it needs strategic guidance. An agent might use it to plan how to approach a task, to get past a point where it is stuck, or to have its work reviewed before finishing.

**Roster.** The agents a coordinator can delegate to. The advisor is no part of it. It functions whether a roster exists or not, and it is never written into `subagents.predefined_agents` or `workflows.predefined_agents`. The coordinator's `list_agents` tool omits it, `send_to_agent` cannot address it, and roster agents have no access to it.

**`advisor_20260301`.** The advisor as a server tool on the Messages API. There the advice returns in `advisor_tool_result` blocks. Managed Agents configures the advisor through the `advisor` member of the agent's `multiagent` block and delivers the advice through thread events.

**Redacted advisor.** A model whose advice the agent reads server-side while the client gets `[{"type": "redacted"}]`. Claude Opus 5.6 (`claude-opus-5-6`), the default advisor choice, is one.

**Plaintext advisor.** A model, such as `claude-opus-4-8`, whose advice the client can read. It is valid only for an agent whose own model is `claude-opus-4-8` or below. Agents on Claude Opus 5 and later, Claude Sonnet 5.5 and later, Claude Fable 5.1, Claude Fable 5.2, Claude Mythos 5.1 or Claude Mythos 5.2 pair with redacted advisors only, which leaves them without client-readable advice.